Eval runners for Claude apps follow a short sequence: load the inputs, run the app against each one, grade every output, save per-case results to disk, and print a summary. The form is flexible. A script, a test file or anything else suited to the repository will do, provided it stays simple and matches the codebase, for instance a Click CLI in a `scripts/` directory full of them, or a pytest test where everything uses pytest.